# Which Request Retrieves a Claude User Profile on Your Platform?

The Get User Profile operation, `GET /v1/user_profiles/{user_profile_id}`, returns the stored details of one user profile, which is a record of an entity that your platform serves. The URL and the authentication depend on where you reach Claude. All three curl forms below end in `/v1/user_profiles/$USER_PROFILE_ID` and send `anthropic-version: 2026-10-21`.

**If you call the Claude API directly,** use `api.anthropic.com` with your API key as a bearer token:

```bash
curl https://api.anthropic.com/v1/user_profiles/$USER_PROFILE_ID \
    -H 'anthropic-version: 2026-10-21' \
    -H "Authorization: Bearer $ANTHROPIC_API_KEY"
```

**If you use Claude Platform on AWS,** the host includes your AWS region, the request is signed with SigV4 from your AWS credentials, and it carries a session token and a workspace ID:

```bash
curl https://aws-external-anthropic.$AWS_REGION.api.aws/v1/user_profiles/$USER_PROFILE_ID \
    -H 'anthropic-version: 2026-10-21' \
    --aws-sigv4 "aws:amz:$AWS_REGION:aws-external-anthropic" \
    --user "$AWS_ACCESS_KEY_ID:$AWS_SECRET_ACCESS_KEY" \
    -H "x-amz-security-token: $AWS_SESSION_TOKEN" \
    -H "anthropic-workspace-id: $ANTHROPIC_AWS_WORKSPACE_ID"
```

**If you use Google Cloud (Anthropic managed),** the path names your project, and the bearer token comes from gcloud:

```bash
curl https://claude.googleapis.com/v1/projects/$ANTHROPIC_GOOGLE_CLOUD_PROJECT/locations/global/claudeOrganization/invoke/v1/user_profiles/$USER_PROFILE_ID \
    -H 'anthropic-version: 2026-10-21' \
    -H "Authorization: Bearer $(gcloud auth application-default print-access-token)"
```

| Platform | Host | Credential |
|---|---|---|
| Claude API | `api.anthropic.com` | API key as bearer token |
| Claude Platform on AWS | `aws-external-anthropic.$AWS_REGION.api.aws` | SigV4 with access key, secret key and session token |
| Google Cloud (Anthropic managed) | `claude.googleapis.com` | gcloud access token as bearer token |

Among these three commands, only the AWS one contains a region variable or sends `anthropic-workspace-id`. The Google Cloud path uses `locations/global`.